**Forum thread: "Nightly workflow run dies differently every time"**

**dana_k:** We use dynamic workflows in Claude Managed Agents (the beta), where the agent writes a program and a run fans it out over many threads. Monday's run ended with `program_error`. On Tuesday there was a `workflow_run.error` and no run. On Wednesday one thread just stopped. Monday's run had over 1,000 threads, so did we hit the cap?

**rsingh:** The thread count doesn't show that. The 1,000 limit counts agents the workflow starts, and the server can run a failed agent again on a new thread. Exceeding the limit ends a run with `thread_limit_error`.

**olu:** For Monday, read the failed threads' events, because `program_error` doesn't name its cause. You get it when a thread's rate-limit or overload retries are exhausted and the workflow lets that end the run. Thread requests share your organization's Messages API rate limits for that model with your other traffic, so leave room or request higher limits.

**rsingh:** Tuesday is a refused start. One cause is a workflow that is over an unpublished server limit when the agent starts it. Going over such a limit later also sends `workflow_run.error`, and the run can end with `unknown_error`. A broken rule other than a limit, found after the start, can end it with `program_error`.

**olu:** On Wednesday, check that thread's own stream. A `session.error` whose message names a rate limit means the per-minute limit across all your organization's sessions. Wait a minute, then ask the agent to continue. With async tools, the server retries such a tool call instead.